**Q: My Zoom Video SDK app on Windows compiles and runs, but none of my callbacks ever fire. What should I check first?**

Check whether your app runs a Windows message loop, the pump that processes Windows messages. The `video-sdk/windows` skill in the partner-built Zoom plugin (GitHub repository anthropics/knowledge-work-plugins) puts "callbacks not firing" first on its list of the most critical issues from real debugging. It blames a missing Windows message loop and says this accounts for 99% of issues. That percentage is the skill's own figure. The skill marks its guide on the subject, `troubleshooting/windows-message-loop.md`, as CRITICAL. It also lists frozen video as a symptom of not processing Windows messages, and the fix it gives there is to add a message pump to the main loop.